**Accepted and rejected `content` in a programmatic `tool_result` (Claude API, JSON)**

A `tool_result` block returns a tool's output to its caller. When the caller is Claude's script in the code execution container (programmatic tool calling, `code_execution_20260120` or later), the block's `content` must be a string or `text` blocks. Image blocks, document blocks and every other content block type are rejected. The string form looks like this:

```json
{
  "type": "tool_result",
  "tool_use_id": "toolu_01",
  "content": "[{\"customer_id\": \"C1\", \"revenue\": 45000}]"
}
```